**Keeping the Claude apps gateway database password out of process listings**

On a shared or monitored machine, a password passed on the command line leaks into places you may not expect. While you create the Amazon RDS instance for Claude apps gateway with `aws rds create-db-instance`, the process table and audit/EDR logs reveal whatever is given to `--master-user-password`. On such hosts, put the password in a file with mode `0600` and have the AWS CLI read it from there. The option for this is `--cli-input-json`.